**How to shortlist a Claude setting under a per-task cost ceiling, in Python**

This script filters Anthropic's November 3, 2026 DeepResearch Bench II results, which grade research agents on expert-derived rubrics. Scores and token costs cover the 44 tasks that every setting answered and the judge fully graded. Each setting pairs a model with an effort level; Claude Fable 5.2 was measured before release.

```python
settings = [  # name, score %, USD per task
    ("Claude Sonnet 5.5 high",  57.2, 1.13),
    ("Claude Opus 5.5 medium",  59.6, 1.68),
    ("Claude Fable 5.1 low",    60.2, 3.85),
    ("Claude Fable 5.1 medium", 62.1, 4.77),
    ("Claude Fable 5.1 high",   62.5, 6.10),
    ("Claude Fable 5.2 low",    54.5, 1.50),
    ("Claude Fable 5.2 medium", 55.0, 2.20),
    ("Claude Fable 5.2 high",   57.7, 4.86),
]

def best_under(ceiling):
    return max((s for s in settings if s[2] <= ceiling), key=lambda s: s[1])
```

1. **At $1.50 USD**, Claude Sonnet 5.5 wins; it also costs less than Claude Fable 5.2 at `low`.
2. **At $2.50 USD**, the pick is Claude Opus 5.5, 2.4 points over Claude Sonnet 5.5 (95% interval 1.0 to 3.8). Claude Fable 5.2 at `medium` fits but was only 0.6 points above its own `low` (-0.6 to 1.8).
3. **At $5.00 USD**, Claude Fable 5.1 at `medium` leads, 1.9 points over its `low` (0.6 to 3.1). Claude Fable 5.2 at `high` also fits, yet its 0.5-point edge on Claude Sonnet 5.5 (-1.2 to 2.2) came at 4.3 times the cost.
4. **With no ceiling**, Claude Fable 5.1 at `high` beat Claude Opus 5.5 by 2.8 points (1.4 to 4.3).

The script ignores stopped attempts. On all 50 tasks, with those counted as 0, the gaps of Claude Opus 5.5 and of Claude Fable 5.1 at `high` against Claude Sonnet 5.5 both have intervals spanning zero.